When Claude Code finishes without a clear answer on a connector's status, you confirm it yourself. Open claude.ai/customize/connectors, verify that the connector (a remote Model Context Protocol server on your claude.ai account) shows as connected, and then use `/reload-plugins`, which reloads connectors as well as plugins in an open session. These two steps apply whenever `claude mcp add --web` stops with a message containing `Claude Code can't tell if` or `claude.ai didn't say whether`.